**Some tool calls look really slow in my Claude Code traces. How can I tell whether the tool was slow or whether it just sat waiting for someone to approve it?**

Look one level below the tool span. In Claude Code's beta distributed tracing, a `claude_code.tool` span, which represents one tool call, has two child spans that split the time for you.

`claude_code.tool.blocked_on_user` covers the time spent waiting on a permission decision. `claude_code.tool.execution` covers the execution itself. A long first span means the delay was the permission decision, and a long second span means the tool's work took the time. The `claude_code.tool` span itself sits under the turn's `claude_code.interaction` span.